An engineering manager at a software firm has teams on both Claude Tag and Claude Managed Agents. He wants every agent to carry its own credential, and he asks whether both teams can start right away.

The feature he is asking about is Workload Authorization Grant (WAG), an open standard built on OAuth that gives agents a traceable identity and scoped access. The answer differs by product. As of December 8, 2026, WAG was a public beta in Claude Tag, where the way to get started was to explore the docs. In Claude Managed Agents it was a private beta, so that team had to request access. The Claude Managed Agents private beta covered both hosted and self-hosted deployments.